# Practice problems: inputs for an agent in a self-hosted sandbox

An agent on Claude Managed Agents (beta) reviews a codebase inside a `self_hosted` environment, where tools run in the team's container under the Python `EnvironmentWorker`. Solve each problem, then compare answers.

**Problem 1.** The agent needs a GitHub repository and two data files. How do they get into the sandbox?

*Answer.* The team delivers them. Anthropic mounts `file` and `github_repository` resources only for `cloud` environments. Record pointers with `sessions.create(metadata={...})`, and have the team's orchestrator clone the repository and fetch the files before dispatch.

**Problem 2.** The agent must call an internal service with a token. A colleague proposes a vault `environment_variable` credential. Will it work?

*Answer.* Not yet. In `cloud`, the secret is substituted at Anthropic-managed egress. A self-hosted sandbox's egress belongs to the team, so no substitution point exists. Use MCP credentials or a host-side custom tool.

**Problem 3.** Where do the agent's skills end up, and what does the download need?

*Answer.* `EnvironmentWorker` or `AgentToolContext` places them in `{workdir}/skills/`, given a `client` and a `session_id`. In a `cloud` environment the download would be automatic.

**Problem 4.** The team turns the setup into a deployment that targets the same environment. Can the deployment list the repository as a resource? Can it list a memory store?

*Answer.* The repository is refused, because deployments on self-hosted environments share the session rule that only `memory_store` resources are accepted. The memory store is allowed, but the Console deployment form does not offer it for these deployments, so the team adds it through the API or SDK.